**Q: Does it matter which tab my driver flags as active? The real browser knows anyway.**

It matters. With the beta browser toolset (`browser_toolset_20260801`) in the Anthropic TypeScript SDK, your `confirm` approval callback is shown the tab URL from your driver's last `browserState` report. It does not ask the browser. An inaccurate report therefore puts the wrong page in front of whoever approves the call.

Three rules follow for a driver. Exactly one tab is marked `active`, and the mark has to be true. Every member tool that accepts a `tab_id` has to act on that tab. Once `new_tab` has run, the freshly opened tab must be the sole active one; otherwise the call fails.